Kwame runs several Claude Code background sessions and moves among them from agent view. Attached to one, he asks a quick aside, then remembers another session he needs to check. He has been waiting for the answer before leaving, afraid of losing it.

Waiting isn't needed. The aside is a `/btw` side question, shown in an overlay. With that overlay open in an attached background session, pressing `Left` detaches and returns him to agent view. The side question keeps running while he is away. The next time he attaches to the session, the overlay reopens, showing either the side question or its answer.

This behavior depends on the version. Before Claude Code v2.1.257, `Left` didn't detach there, so Kwame needs v2.1.257 or later to leave this way.